**The user gave a duration; the Claude tool call has an end time**

Nowhere does the message "Schedule a 30-minute sync with alice@example.com and bob@example.com on Monday, March 30, 2026 at 10am." state when the meeting ends. In the expected output of Anthropic's one-call Claude API example, `claude-opus-5-6` produces `'2026-03-30T10:30:00'` for `end`, half an hour after the `start` value `'2026-03-30T10:00:00'`. It fills `title` with `'Sync'` and puts `'alice@example.com'` and `'bob@example.com'` into `attendees`. These values make up the structured `input` of the `tool_use` block that calls `create_calendar_event` in Ring 1 of the "Build a tool-using agent" tutorial.